Marijke trains new staff at a real estate office and is preparing a one-page handout. The office uses Omnicasa, a real estate CRM, and she wants to list the ready-made routines that come along when a colleague adds it to Claude.

The Omnicasa plugin for Claude includes three skills, each covering one kind of job:

- `daily-briefing` gives an agent the agenda grouped by property visit, plus due and overdue tasks.
- `listing-texts` writes, rewrites or translates property ad texts and descriptions in Dutch, French and English, and saves them after approval.
- `omnicasa-basics` holds the house rules for working in Omnicasa with the omnicasa tools.

Each skill states when it should be used, so Marijke can pair every name with an occasion: a morning overview, a listing text, or any task that reads or changes Omnicasa data.